**`allowed_callers` is not a security boundary**

`allowed_callers` on a Claude API tool definition controls how the tool is presented to Claude, and it is validated against `tool_choice`. It is not a hard API-level block on direct calls. In programmatic tool calling (calls made from Claude's code, with code execution version `code_execution_20260120` or later), supported models such as `claude-opus-5-6` are strongly guided to respect the field. Do not rely on it for security, and keep the client ready to handle a direct `tool_use` for any tool it defines, even one configured like this:

```json
"allowed_callers": ["code_execution_20260120"]
```